A consultant reviewing a roofing client's new chat setup wants a short list of what the assistant can newly add to the job records, as distinct from what it only looks up.

The Trussi AI plugin, which links the Trussi roofing CRM to Claude, lists three tools whose names begin with "create":

```
trussi_create_calendar_event
trussi_create_comment
trussi_create_quote
```

They match actions the plugin's listing describes: creating calendar events, adding comments and creating quotes, all taken with the user's permissions. The listing also mentions moving projects through the pipeline as an action. It says that read and write are separate scopes the user approves when connecting, and it warns that Anthropic does not control which tools developers make available and cannot verify that they won't change.